# True or false: five claims about the Anthropic PHP SDK

In these claims, "middleware" means application code that receives each HTTP request of the client along with `$next`, the closure that runs the remaining chain and sends the request.

**1. A middleware must always call `$next`.**
False. One call forwards the request, but a middleware may return its own response, a cached one for instance, without calling it. Later middleware then doesn't run and the request is never sent.

**2. Editing a request in middleware breaks its cloud-platform signature.**
False. Token refresh and signing or authorization for cloud platforms occur inside the innermost `$next`, after your edit, and recur on each `$next` call.

**3. A callable middleware's third parameter is reserved.**
True. The SDK fills it on every call with the request's `Anthropic\RequestOptions`, the merge of client options and per-call options. Declare `?RequestOptions $options = null` to read something like `fallbackState`, and don't write to the object. A callable using that position for another purpose needs rewriting.

**4. After `$page = $client->beta->messages->batches->list(limit: 20);`, `$page->getItems()` returns every batch.**
False. It covers the current page only. Looping with `foreach ($page->pagingEachItem() as $item)` issues more network requests and walks the current page plus all later ones.

**5. The way to enable a beta is an `anthropic-beta` entry in `extraHeaders`.**
False. Use the `betas` parameter of a beta method. A companion rule governs `extraQueryParams`: set any given query parameter there or as a documented parameter, in one place only.